Consider a marketplace whose default installation setting is `available` and an organization-owned plugin that inherits it, so the plugin has no organization-wide setting itself. An admin then writes `available` to the plugin's `organization` target through the Claude Enterprise Plugins API. The value matches, yet the plugin now ignores future changes to the default until that setting is removed, a step that does not touch group settings. The field reporting this state, now `false`, is `organization_installation_preference_inherited`.